# Where a skill's instructions are written

Telling an agent how to carry out a task usually works through ordered steps, sample inputs paired with their outputs, and notes on common edge cases. The Agent Skills format recommends exactly those three sections but enforces no template, leaving authors free to organize the text in any way that helps an agent do the job well. This free-form writing is done in Markdown and is placed after the YAML frontmatter, the header that holds fields like `name` and `description`. It forms the body of the skill's `SKILL.md` file.